**Q: When a plugin delete succeeds, is the response empty, or is there a body I can check in my script?**

There is a body. A successful call to the Plugins API's Delete Plugin endpoint (`DELETE /v1/organizations/plugins/{plugin_id}`, for Claude Enterprise organizations) returns HTTP 200 with a `BetaDeletedPlugin` object, such as:

```json
{
  "id": "plugin_01JyHfbRkZvD1gW7oTqXc3Ne",
  "plugin_id": "plugin_01JyHfbRkZvD1gW7oTqXc3Ne",
  "type": "plugin_deleted"
}
```

In this example `id` and `plugin_id` both hold the ID of the deleted Plugin, and `type` is `plugin_deleted`. Your script can check for status 200 and log the returned ID. That response means the Plugin and every version it held have been permanently deleted.